**Since Claude supports MCP tools, I assumed I could put `result.content` from an MCP tool call straight into my `tool_result`. Is that right?**

It isn't. The Model Context Protocol (MCP) and Anthropic's Messages API use different content blocks. An MCP tool call returns a `CallToolResult`, and your client must convert it into Anthropic content blocks before sending it to Claude in a `tool_result`, the block that answers Claude's `tool_use` request.

The Python "Build an MCP client" tutorial defines its own helper, `tool_result_content(result)`, which takes a `CallToolResult` and returns a list of Anthropic blocks, converting each kind separately. For text, the conversion looks like this:

```python
content: list[dict] = []
for block in result.content:
    if isinstance(block, TextContent):
        content.append({"type": "text", "text": block.text})
```

The helper also handles supported images, text resources and unsupported kinds such as audio. `TextContent` and `CallToolResult` come from `mcp_types`.